**I remember that `apiKeyHelper` in my user settings didn't carry over when the TypeScript Agent SDK resumed from a session store. Is that still the case?**

That describes versions before Agent SDK v0.3.222, when the TypeScript SDK copied only credentials and `.claude.json`. From v0.3.222 on, auth configured in settings, such as `apiKeyHelper`, works when you resume from the store.

A run resumed from a `SessionStore` uses a temporary config directory, and the TypeScript Claude Agent SDK seeds it from your real one with three things: credentials, `.claude.json`, and your user `settings.json`. The settings copy has a few keys stripped, including `enabledPlugins` and `extraKnownMarketplaces`.

The Python SDK differs: it copies only credentials and `.claude.json`, so a user-level `apiKeyHelper` fails there with `Not logged in`.